**Shortest way to drop third-party requests in a Node driver for Claude's browser?** *Playwright, and I already have a `urlPolicy`.*

Add a route on the Playwright browser context inside your driver class, and call the check that your `urlPolicy` already uses. For the TypeScript SDK's browser toolset (beta), with an example check that isn't production grade:

```typescript
const ALLOWED_HOSTS = ["example.com", "iana.org"];
const SCHEME_PREFIX = /^[a-z][a-z0-9+.-]*:/i;

function isAllowed(url: string): boolean {
  if (url.toLowerCase() === "about:blank") {
    return true;
  }
  const withScheme = SCHEME_PREFIX.test(url) ? url : `https://${url}`;
  const parsed = URL.parse(withScheme.replaceAll("\\", "/"));
  const host = parsed?.hostname ?? "";
  const listed = ALLOWED_HOSTS.some((name) => host === name || host.endsWith(`.${name}`));
  return (parsed?.protocol === "http:" || parsed?.protocol === "https:") && listed;
}

await context.route("**/*", (route) =>
  isAllowed(route.request().url()) ? route.continue() : route.abort("blockedbyclient")
);
```

Sharing `isAllowed` means the rules are written once. Three kinds of traffic bypass this hook: redirect hops, service-worker requests and WebSocket handshakes. Block service workers, and cover the other two with a hook that can see them.